Encrypted prompts, responses, and model reasoning that Anthropic writes to a customer's own bucket under Enterprise Frontier Safeguards (EFS, in beta) are kept there for a limited time. This category of data is called Sealed Safety Data, and it uses Anthropic's encryption format. Its stay is measured in days from the moment the request was sent, and EFS calls that span the retention period.